**Interview practice: designing a long data-cleaning agent on Claude Opus 5**

*The interviewer describes an agent that calls Claude Opus 5 through the Claude API for dozens of tool-use requests in a row.*

**"How would you bound the total work?"** Separate the target from the limit. A task budget sets a target for the whole agent loop. `max_tokens` is a hard cap on output, yet every request in the loop gets its own, so it doesn't describe the loop's total.

**"The agent is too slow and too expensive. What do you change?"** Lower `output_config.effort`. Effort sets how much work goes into the whole response, so a lower level scales everything down, thinking included. For the opposite complaint, shallow or rare thinking, raise effort and then steer thinking from the prompt. The `thinking` field answers a different question, namely whether Claude thinks in thinking blocks.

**"You add compaction. Which thinking setting does the summary use?"** Compaction makes a summary call, and that call takes whatever `thinking` the request has. This holds for the `compaction` field and for a `compact_20260112` edit. The call works within `max_tokens`, so a strong candidate mentions leaving enough room.

**"Resumable Messages is on, and a response ends partway through thinking. Can you save the partial block and replay it?"** No. The unfinished `thinking` block never appears in `content`, it has no signature, and it can't be sent back. Only the Resumable Messages token continues it, which makes the token the thing to keep.